**Which tools ship with the Samsara MCP plugin for Claude? Exact names, please.**

The Samsara MCP plugin, which connects Claude to a user's Samsara account, provides five tools:

- `describe_query`
- `read_reference_card`
- `report_agent_experience`
- `run_query`
- `samsara_assistant`

These are the names shown on the plugin's listing in the Claude marketplace. Claude uses Samsara's tools to find the queries available for the user's account, to run those queries against live Samsara data, and to work through multi-step tasks such as building a weekly report.